Two report-writing systems score differently on Fatima's test, and her director asks why. Each task makes the system find documents, draw a conclusion and lay it out in a fixed format. A failure is simply a zero, so she cannot say which step went wrong.

This is the situation covered by "One capability per task", a check in the audit checklist of the eval-audit-and-sweep skill in Anthropic's cwc-workshops repository. The check asks whether a failing task tells you *what* failed. A task that needs retrieval and reasoning and formatting to pass will show 0 whenever any one of them breaks, which makes the score undiagnostic. The checklist does not reject such tasks: they are fine for a headline end-to-end number. Claude should flag them when the user wants to know *why* systems differ, as Fatima does.